A single-organization Compliance Access Key can access one organization through Claude's Compliance API and no other. The organization's primary owner or an organization owner creates it in claude.ai, in an organization that is part of a Claude Enterprise tenant:

1. Open **Organization settings** > **API** (`claude.ai/admin-settings/api-access`).
2. In the **Keys** section, click **Create key**.
3. Name the key and select one or more scopes.
4. Click **Create**.